The Admin API has organization commands in Claude's `ant` CLI, and this one lists your organization's members:

```bash
ant organization:users list
```

Managing your organization this way requires the latest version of `ant`. The `org:admin` scope is available at sign-in only if you hold the admin role. A sign-in with that scope has a wider reach than a usual one: it can make changes across your organization, while a usual sign-in works in a single workspace.